Live previews of an agent's messages or thinking are opt-in on a Claude Managed Agents (beta) session stream. A client that wants them receives two preview event types, `event_start` and `event_delta`, on the server-sent events stream. To request previews, add the optional `event_deltas[]` parameter to StreamEvents, set to `agent.message` for messages or `agent.thinking` for thinking.

```
GET /v1/sessions/{session_id}/events/stream?event_deltas[]=agent.thinking
```